Adequate power for a study's key hypotheses depends on how many participants are recruited, screened and enrolled, and a bare figure is hard to check. A protocol should therefore give enough detail to validate the arithmetic and to assess the feasibility of enrolling and following the necessary participants. This instruction opens Section 9.2 (Sample Size Determination) of FDA-Clinical-Protocol-Template.md, an asset of the clinical-trial-protocol skill in Anthropic's anthropics/healthcare repository.